Owen, a junior developer in his first week, runs `claude agents` because his mentor said it would show his Claude Code tasks. He sees a few headings with a description under each, a sentence near the bottom, and no tasks at all. He wonders whether the install is broken.

Nothing is wrong. This is how agent view, Claude Code's research preview screen for background sessions, looks before the first session has been dispatched. In place of the session list it shows the empty section headers, each with a description, plus a one-line explanation above the input.

To start, Owen types a task description in the input at the bottom, for example `investigate the flaky checkout test`, and presses `Enter`. That dispatches his first session, a full Claude Code conversation that keeps running without a terminal attached. The table fills in as sessions start.